`configs` can't enable a member that your driver class lacks. In the beta browser toolset of Anthropic's Python and TypeScript SDKs, a member is a browser operation such as `read_console`, and turning on one the class doesn't implement is a configuration error. One exception applies: a class that overrides `execute` avoids the error, since the SDK then counts every member as implemented.